**What should an "All methods" checkbox send for a Claude Tag block entry?**

*Our internal form currently ticks every method box and submits the full array.*

Have it send `null`:

```json
{"match": {"hosts": ["example.com"], "methods": null}, "action": {"type": "block"}}
```

The full array means something narrower. In the Claude Tag API (beta, Claude Enterprise organizations only), `methods` takes `GET`, `HEAD`, `POST`, `PUT`, `PATCH`, `DELETE` and `OPTIONS`, and a block entry, the domain entry that refuses requests, blocks only the methods that it lists. With all seven ticked, a request that uses another method, such as `PROPFIND`, still isn't blocked by that entry. Treat "All methods" as its own state in the form, mapped to `"methods": null`, and keep the array for partial selections.